**`-claim-mode` is required with `-api-version auto`**

`-claim-mode` selects how `cma-dispatcher` gives a CMA session its Kubernetes Sandbox: `sandbox_claim` for the claim path, where it creates a SandboxClaim, or `direct` for the direct path, where it creates the Sandbox itself. When `-api-version auto` is used to detect the Agent Sandbox API version from the cluster, `-claim-mode` has to be set as well. The requirement exists so that an upgrade of the cluster cannot change which path the dispatcher uses.